Two scripts came out of Devon's social media marketing tool on the same afternoon, both from one generic prompt sent to the Claude API. The script about programming was full of hype and explained nothing. After he rewrote the prompt to be more instructive, the script about surfing read like a lecture.

Devon had met the problem that routing workflows address: a single generic prompt can't handle very different request types effectively. A programming topic calls for educational content with clear explanations and definitions. A surfing topic works better as an entertainment script that emphasizes excitement and visual appeal.

In a routing workflow, his server first asks Claude to place the topic in one of several predefined genres. It then picks the prompt template written for that genre, so "programming" receives the educational template and "surfing" receives the entertainment one.